Registered, activated, and assigned to a workspace are three stages that your own Amazon S3 bucket can be at in the Enterprise Frontier Safeguards beta, and each has a Claude Console label and an Admin API value. Registration without activation is **Needs setup**, or `pending_configuration`. Activation with no workspace using the bucket is **Ready**, or `available`. One or more workspaces set to use it makes it **Active**, or `active`. The API values are returned in `status.type`.